**Tried `claude ultrareview --trust-workspace 1234`, then `--trust-workspace false` to switch it off. Both fail. What's the syntax?**

In Claude Code, `--trust-workspace` is a bare flag that trusts the folder for one `claude ultrareview` run, and it accepts no value. When anything other than another flag follows it, such as a PR number or `false`, no review starts, the exit code is 1, and you see:

```text
Ultrareview did not start: `--trust-workspace` takes no value
```

Place the PR number or base branch ahead of the flag:

```bash
claude ultrareview 1234 --trust-workspace
```

If you don't trust the folder, omit the flag altogether. With it, git and Claude Code can run programs named in the folder's git configuration and project settings. The flag requires v2.1.309 or later.